`CLAUDE_CODE_NATIVE_CURSOR` is a Claude Code environment variable that, when set to `1`, shows the terminal's own cursor at the input caret in place of a drawn block. That cursor follows the terminal's blink, shape, and focus settings. The value `0` is read the same way as an unset variable. As a result, `0` doesn't restore the drawn block in a session where the terminal's own cursor is already on.

```bash
export CLAUDE_CODE_NATIVE_CURSOR="1"
claude
```